A parent organization with several linked Claude Enterprise organizations can fetch plugin `.zip` archives from its child organizations, personal-marketplace plugins included, without a separate key for each. This works only for a key created to cover all of the parent's linked organizations, scoped `read:org_audit` or `read:compliance_org_data`, and only where the child can use the Plugins API. The request picks the child by adding `organization_id` to the query string of Download Plugin Version Archive (`GET /v1/organizations/plugins/{plugin_id}/versions/{version}/content`).